A sender, a subject and an ID are an example of what an event should contain: enough for a client to tell which event it is and to triage it. When the client wants the complete content, it retrieves that through the server's tools. Servers implementing the Beta MCP Events extension (`io.modelcontextprotocol/events`) should design their event data along these lines, a practice known as sending minimal payloads.